How does a developer make an agent search, say, `help.example.com` when its Claude Managed Agents (beta) cloud environment restricts outbound traffic with `limited` networking? The site is named twice. One entry is on the environment, in the list of reachable hosts, and it also lets code in the sandbox contact that host. The other entry is on the search tool and makes it search that site. The environment's list is `allowed_hosts`, and the `web_search` tool's list is `allowed_domains`.